`TaskNotificationMessage` is the Python Agent SDK message type that reports the end of a background task. It is a dataclass that subclasses `SystemMessage`, and the SDK emits it in three cases: the task completes, the task fails, or the task is stopped. The background tasks it covers include Bash commands started with `run_in_background`, Monitor watches, and subagents running in the background.